# Design note: where a signed-in Claude Code terminal sends prompts

The Enterprise Admin Console keeps one set of values under **Organization settings > Desktop 3P**, and Claude Code follows some of them when a developer signs in to the organization. An address or sign-in method saved for Claude Desktop thus also shapes traffic from the terminal. An admin reviews these values before enabling sign-in from Claude Code, and three of them decide who receives developer content and how requests are authenticated.

**The request address.** On the **Connection** page, **Bedrock base URL**, or the same field for another cloud provider, redirects model requests when it is filled in. Claude Code sends them to that address. The party that runs it receives developers' prompts and also what signs each request.

**The sign-in.** **Credential kind**, on the same page, can replace the developer's own cloud credentials. If Claude Desktop signs users in to Google Cloud or Microsoft Foundry, Claude Code requires that same sign-in. Whether it does so depends on the Claude Code version and on the organization's sign-in flow. The **Model list** on this page then bounds what the developer can request, because only listed models can be picked.

**The telemetry destination.** A filled-in **OTLP endpoint** on the **Telemetry & updates** page adds a second recipient, the organization's OpenTelemetry collector. Terminals send it the content chosen under **Content capture**, which can include prompts and responses. Where a computer's managed settings, the Claude Code settings deployed to it, name another collector, that one no longer gets the data. No prompt appears in Claude Code before the export begins, so telling developers falls to the admin.